A desktop manager supports a mixed set of Windows PCs, some on subscription Office and some on older one-time-purchase copies. He wants to write a single instruction for viewing the Claude panel's console and asks whether the same steps fit every machine.

They do not. The debug command of Anthropic's claude-for-msft-365-install plugin says the method depends on the WebView engine, the embedded browser in which Office runs the Claude Office add-in.

- Current Microsoft 365 on Windows 10 or 11 with the WebView2 runtime gets Chromium. This is the common case, and devtools open with right-click → **Inspect** inside the task pane.
- Older perpetual Office, or a machine without the runtime, may still be on IE11/Trident. For legacy Office 2019/2021 perpetual, devtools open through `C:\Windows\SysWOW64\F12\IEChooser.exe`, run from an admin PowerShell.

His instruction therefore needs two branches, one per engine.